**Q: I've been running Claude Code for months and just got `API Error: Stream idle timeout - no chunks received` for the first time. Which topic should I read up on?**

It depends on how your session reaches the model. In the usual case, this message relates to Claude Code's streaming idle watchdogs, so start with the documentation topic titled "Streaming idle watchdogs".

If your Claude Code traffic goes through a Claude apps gateway, there is a second topic for the same message, titled "Long thinking ends in proxy timeouts". It deals with long thinking that ends in a timeout at the proxy. The lookup table at code.claude.com/docs/en/errors links to both from this message.